Environment separation on Claude Platform uses three workspaces, each a distinct division of one organization's API usage. Development is for testing and experimentation and runs with lower rate limits. Staging is for pre-production testing and uses production-like limits. Production carries live traffic, with full rate limits and monitoring. The arrangement keeps experiments in a different workspace from the one serving real requests.